Farah noticed something odd while building a leaderboard from the Claude platform's beta organization Analytics API: one query came back in ascending order, but when she sorted by a metric, the biggest values came first. She had not chosen a direction either time.

That is the documented default. The sort direction type, `BetaAnalyticsOrder`, is `"asc"` or `"desc"`. It defaults to `asc` for the endpoint's sort column and to `desc` when `order_by` names a metric, which produces a top-N ranking. The direction applies to `order_by`, or to the endpoint's default sort field when `order_by` is omitted. For her leaderboard, naming a metric in `order_by` already puts the highest values on top. If she wants the lowest values of that metric first, she has to set the direction to `asc` explicitly.